Live artifacts, the kind of artifact made in Claude Cowork before August 19, 2026, remain in use for certain organizations. An organization keeps using them if it has customer-managed encryption keys (CMEK), zero data retention (ZDR), or a HIPAA-ready configuration. Any one of these three setups is enough. Elsewhere, artifacts made in Cowork on or after that date work like any other Claude artifact.